With a list of file IDs taken from the Claude API's code execution tool results, the last job is putting each generated file on disk under its own name. The Anthropic Python SDK fetches the name and the content through separate Files API calls:

```python
for file_id in file_ids:
    file_metadata = client.files.retrieve_metadata(file_id)
    file_content = client.files.download(file_id)
    file_content.write_to_file(file_metadata.filename)
```

The metadata supplies `filename`, and the download supplies the content. The method on the downloaded content that performs the local save is `write_to_file`.